**I set `thinking: {"type": "adaptive", "display": "summarized"}` on my Claude API ticket classifier, so every response should have a `thinking` block. Some don't. Bug?**

No, that is expected. The setting lets you read a summary of how Claude reached a classification, but it doesn't guarantee one each time. Claude can skip thinking on a simple ticket, and those responses contain no `thinking` block.

Write your code so that the block is optional, and select content by type. In Python, with `message` as the response from `client.messages.create`:

```python
thinking_blocks = [b for b in message.content if b.type == "thinking"]
text = next((b.text for b in message.content if b.type == "text"), "")
```

An empty `thinking_blocks` list is a normal result.